**Q: New to server-side fallbacks. Does the backup model think the same way my original request asked for, and can I change that per backup?**

You can set it per entry. In the Claude API's beta Messages API, each `fallbacks` entry names a substitute `model` tried when the requested model declines for policy reasons, and its optional `thinking` field configures thinking for that attempt. It accepts `BetaThinkingConfigEnabled`, `BetaThinkingConfigDisabled`, `BetaThinkingConfigBetweenTools`, `BetaThinkingConfigAdaptive` or null.

If you leave the field out, the rule that applies with the `server-side-fallback-2026-07-01` beta header is that the attempt reuses the request's `thinking`, provided the entry's `model` supports that thinking `type`. Separate rules cover a substitute model that lacks support for the request's type.